Claire, a technical writer, needs plugins from a private catalog at an `https://` git address. The repository opens in her browser, but Claude Code reports `HTTPS authentication failed`.

Claude Code can't prompt for a password while cloning a marketplace (a plugin catalog), so her git credential helper must already hold a token for the host. For a repository on GitHub, she runs:

```shell
gh auth login
gh auth setup-git
```

On any other host, she stores a personal access token in her git credential helper. To test the result, she unsets `GIT_ASKPASS` in her terminal, because Claude Code ignores that password-prompt program, and runs:

```shell
git -c core.askPass= ls-remote <url>
```

When that command succeeds without prompting, Claire repeats the marketplace add or update in Claude Code.